**Q: Only 20 spend limit increase requests come back from the Claude API. What's the max per call?**

The maximum is 1000. On the beta List Spend Limit Increase Requests endpoint, `GET /v1/organizations/spend_limit_increase_requests`, the optional `limit` query parameter is a number with a default of 20, a minimum of 1 and a maximum of 1000. You see 20 results because that default applies when `limit` is left out.

```bash
curl "https://api.anthropic.com/v1/organizations/spend_limit_increase_requests?limit=1000" \
    -H 'anthropic-version: 2026-10-21' \
    -H "Authorization: Bearer $ANTHROPIC_API_KEY"
```

For results beyond one page, pass the response's `next_page` cursor in the `page` query parameter.